Fatima looks after a mixed fleet at a robotics lab: MacBooks, Ubuntu workstations, Windows laptops, and a few people working in WSL. She has her Claude Code policy written but doesn't know where on each disk it belongs.

Claude Code reads a file named `managed-settings.json` from the operating system's system directory. The paths are:

* **macOS**: `/Library/Application Support/ClaudeCode/managed-settings.json`
* **Linux and WSL**: `/etc/claude-code/managed-settings.json`
* **Windows**: `C:\Program Files\ClaudeCode\managed-settings.json`

WSL uses the same path as Linux. The directory name differs too: `ClaudeCode` on macOS and Windows, `claude-code` on Linux and WSL.

No special installer is needed. Fatima can copy the file with whatever tooling already places files on her fleet, then run `/status` inside Claude Code on one machine to confirm the policy applied.